**Bare 403 `permission_error`: what should I check?**

*Linked billing, Claude API. Status 403, type `permission_error`, nothing in the way of a code.*

Start with two causes. First, look at the credential and the endpoint: a customer's access token is refused on endpoints that don't take it, such as Message Batches. Send that request as your operator service account, the service account that operates your OAuth app. Second, look at how your own organization is billed. If Anthropic doesn't bill it directly, Anthropic can't bill customers on your behalf, and you need to bill them from an organization that pays Anthropic directly.

Batch creation has one more possibility in this beta: an organization that Anthropic has limited to billing customers gets the same codeless 403.